**Q: I heard Claude for Government already tells Claude Desktop to hide the claude.ai login. Can I skip that setting in the device profile we push?**

No. Claude for Government does send the setting, but the device profile must set it too. The key is `disableDeploymentModeChooser`, and the value `true` hides the claude.ai sign-in option in Claude Desktop. It is one of the required keys for a fleet deployment, alongside `bootstrapUrl` (the address of Claude for Government) and, on version 4.16336.0 or later, `deploymentMode`. Write the value as a string on macOS and Windows and as a JSON boolean on Linux. In a macOS profile it looks like this:

```xml
<key>disableDeploymentModeChooser</key>
<string>true</string>
```